# Worked example: one debugging turn with progress updates on Claude Opus 5.5

A user tells a coding agent on the Claude Messages API, "Logins fail after an hour. Find out why." The app, written with the Python SDK, has turned on the beta display setting for progress updates and wants a status line for each step. A progress update is a short message to the observer about findings and next moves, distinct from Claude's reasoning.

**Setup.** The developer asks for the notes explicitly:

```python
system="Before each tool call, say what you found and what comes next."
```

**First call.** Claude asks to run `read_file` on `auth.py`. The app runs it and builds the next request. The assistant message is the earlier response sent back whole, with any thinking blocks it held, and the tool result follows:

```python
{
    "role": "user",
    "content": [
        {
            "type": "tool_result",
            "tool_use_id": "toolu_01D7FLrfh4GYq7yT1ULFeyMV",
            "content": "from session import retry  # tokens last 3600s",
        }
    ],
}
```

**The update.** Claude could now note that tokens in `auth.py` last an hour and that it is checking whether `session.py` refreshes them. The app shows this as its status line, so the user sees movement during the wait. Claude then reads `session.py`, finds no refresh call, and answers that the retry path never refreshes the expired token.

**A variation.** Suppose the user also needs an exact patch before the investigation ends. Progress updates are the wrong channel for verbatim content like code. The developer would give Claude a custom tool that sends a message.